`earlierNames: true` is the right entry in the server values file when the Kubernetes Deployment of your self-hosted Claude Managed Agents server is named `cma-onprem`. If the Deployment is named `cma-server`, write `earlierNames: false`. Upgrades from 0.15.0 or earlier can't run `helm upgrade` without the setting. Leave it in the file for later upgrades too. While the value is `true`, the commands that you run must use the earlier object names.